A bucket change under Enterprise Frontier Safeguards (EFS, beta) is delayed, and so is taking a workspace off EFS. When one save in the Claude Console or one Admin API request moves a workspace between two Amazon S3 buckets that you own, new Sealed Safety Data can keep going to the old bucket for a while. Keep that bucket and leave Anthropic's access to it in place. Such a move doesn't by itself send new data to Anthropic-managed storage.